**Judging a result without squinting at it**

After each release, Rashid pastes stress-test numbers for his Model Context Protocol (MCP) server into a spreadsheet and decides by eye whether they are acceptable or worse than last time.

MCP Inspector load testing includes flags that judge the result. Thresholds are fixed limits on a run:

- `--load-max-error-rate` for the error rate
- `--load-max-p50`, `--load-max-p95` and `--load-max-p99` for the 50th, 95th and 99th percentile latencies
- `--load-min-throughput` for throughput

A second pair handles comparing against a baseline: `--load-baseline` and `--load-max-regression`. Rashid's "is this acceptable?" question maps to the threshold flags, and his "is this worse than before?" question maps to the baseline pair. Like every `--load-*` flag, each of them requires `--load` on the same command.